**Timeline: Steps 2 to 6 of a first Claude for Manufacturing setup**

The `onboarding` skill configures the Claude for Manufacturing plugin for a plant in twelve steps. Five of them run in this sequence once Step 1 has tested which connectors are live.

**Step 2, bulk document intake.** It waits for Step 1 so that nothing a live connector covers is requested again. Claude names the exact documents in groups and marks covered lines with a tag such as `(skip — NetSuite is connected)`. The user may skip the step and return later with "here's more". The document list and routing table live in `reference/document-intake.md`.

**Step 3, export folder and dropped files.** The user confirms what each file is.

**Step 4, time interview.** Claude records per-source timezones and whether timestamps are zone-aware or naive, followed by shift pattern, production-day boundary, cross-midnight attribution and the planned-production-time definition. The skill rates this as the plugin's highest-risk configuration and keeps the procedure in `reference/time-config.md`.

**Step 5, vocabulary.** Claude captures the plant's own word for each join key and each organizational unit, so that every output uses the plant's language. The step also holds one optional question on report depth: *"Do you want reports summary-first with the detail behind it, or full detail?"* The answer is stored in the profile, where the `ncr-writeup` and `root-cause-capa` skills read it. A deferred answer is not asked for again, and full detail applies by default.

**Step 6, sites.** The user says whether there is one plant or several. Four groups are scoped to a site: time, vocabulary, capability and machining data. Claude asks them per site and offers inheritance in place of a repeated interview, under the rule in `reference/config-profile.md`.